At a marketing agency, only the three people who edit video have any use for a storyboarding plugin. The Owner of the agency's Claude Team organization doesn't want it placed on all forty accounts, yet she wants anyone who picks up a video project to be able to get it on their own.

The availability value that fits is **Available to install**, offered on Team and Enterprise plans for plugins in claude.ai and Cowork. The plugin is listed for members to find, each member installs it if they want it, and they can remove it later. To set it, she opens the **Inventory** tab of **Plugins & skills**, or the **Plugins** page, in **Organization settings**, opens the menu at the end of the plugin's row, and selects **Default access**. If the menu shows **Available**, that is the same value.